A wind farm operator's tooling engineer has two wishes for the company's Claude Code and Cowork usage: a live feed in the monitoring stack, and a way to look up a finished session weeks later. He assumes one integration delivers both.

These are two mechanisms that move data in opposite ways. Cowork's OpenTelemetry logging and Claude Code monitoring push per-event telemetry, including token, cost, and host metadata, while the activity happens. The destination is a collector that his own organization runs.

The Compliance API is pulled instead. Anthropic retains per-session transcripts, and the API returns them when a client requests them, so no collector is involved. Its session endpoints serve Claude Enterprise data only and require a Compliance Access Key.

He points OpenTelemetry logging at his collector for the live feed and calls the Compliance API for the later lookups.